**Q: Just installed employment-legal from claude-for-legal. Can I skip setup and build my profile with customize?**

You can't, because the `customize` skill only adjusts a profile that already exists. It instructs Claude to begin by reading two files: the plugin config at `~/.claude/plugins/config/claude-for-legal/employment-legal/CLAUDE.md` and the shared company profile one level up, `~/.claude/plugins/config/claude-for-legal/company-profile.md`. When the plugin config is missing, or when it still holds `[PLACEHOLDER]` values, Claude is told to stop and redirect you with this message:

> You haven't run setup yet. Run `/employment-legal:cold-start-interview` first — customize is for adjusting a profile you already have.

Complete the cold-start interview, and `/employment-legal:customize` will then have a profile to edit.